To find "How to use the kit", "Deck and facilitator guide" or "Learner workbook" on Claude Academy, look under the course part headed "pK-12 Train the Trainer Kit". The lesson "Introduction: From learner to trainer" sits apart from those three, under the heading "Welcome". Together, these two parts make up the course "AI Fluency for pK-12 Train the Trainer".